**Bootstrap order: Anthropic client or OpenTelemetry first?**

*I'm arranging the startup file of a PHP service. Does it matter whether tracing or the Claude client comes first?*

Tracing goes first. The OpenTelemetry tracer provider must be registered before the first Claude API call that you want traced with the Anthropic PHP SDK. Follow three steps in this order:

1. Build the `TracerProvider`.
2. Register it globally through `Sdk::builder()`, ending with `buildAndRegisterGlobal()`.
3. Create the client with `new Client()`.

```php
$tracerProvider = new TracerProvider(
    new SimpleSpanProcessor((new ConsoleSpanExporterFactory())->create()),
);
Sdk::builder()
    ->setTracerProvider($tracerProvider)
    ->setPropagator(TraceContextPropagator::getInstance())
    ->buildAndRegisterGlobal();

$client = new Client();
```

This version uses a console exporter, so each span is printed. If your startup code makes a Claude call of its own that should be traced, place it below the registration.